**Q: I just added a `CLAUDE.md` to my project and honestly can't tell whether Claude Code picked it up. How can I check?**

Claude Code can list the memory files it loaded, so you don't have to guess from Claude's behavior. Open a new session, make sure Remote Control is off, and run:

```text
/context all
```

In the output, find the list labeled **Memory files** and look for `CLAUDE.md`. If it appears there, the file loaded.

Both conditions are part of the check: use a new session instead of one that was already running, and keep Remote Control off while you run the command. `CLAUDE.md` is the instructions file that Claude Code loads into every session, so this is a useful confirmation after creating it.